Yuki, a student building her first Model Context Protocol (MCP) server in Rust, began by picking arguments out of raw JSON by key and checking each type herself. She wants a cleaner way to say that one tool takes coordinates and another takes a state.

In a server built on the `rmcp` crate, a tool's input is a plain struct that derives `serde::Deserialize` and `JsonSchema`. The weather tutorial defines two of them:

```rust
#[derive(serde::Deserialize, JsonSchema)]
pub struct MCPForecastRequest {
    /// Latitude of the location.
    latitude: f32,
    /// Longitude of the location.
    longitude: f32,
}

#[derive(serde::Deserialize, JsonSchema)]
pub struct MCPAlertRequest {
    /// Two-letter US state code (e.g. CA, NY).
    state: String,
}
```

`MCPForecastRequest` holds the location as two `f32` values for `get_forecast`. `MCPAlertRequest` holds a two-letter US state code such as CA or NY for `get_alerts`. These structs describe what MCP clients send.